**Validating commands for Claude's bash tool**

An application that offers the bash tool (`bash_20250124`) through the Claude API executes the shell commands Claude requests, and it can screen each one first. The screen should be an allowlist, a fixed set of permitted programs. A blocklist fails on any command its author didn't foresee. This Python validator shows the approach:

```python
import shlex

ALLOWED_COMMANDS = {"ls", "cat", "echo", "pwd", "grep", "find", "wc", "head", "tail"}
SHELL_OPERATORS = {"&&", "||", "|", ";", "&", ">", "<", ">>"}


def validate_command(command):
    try:
        tokens = shlex.split(command)
    except ValueError:
        return False, "Could not parse command"

    if not tokens:
        return False, "Empty command"

    executable = tokens[0]
    if executable not in ALLOWED_COMMANDS:
        return False, f"Command '{executable}' is not in the allowlist"

    for token in tokens[1:]:
        if token in SHELL_OPERATORS or token.startswith(("$", "`")):
            return False, f"Shell operator '{token}' is not allowed"

    return True, None
```

Four checks run in sequence. The text must parse with `shlex.split`, it must not be empty, its first token must be one of nine allowed programs, and no later token may be a shell operator or begin with `$` or a backtick.

The last check sees only operators written as separate words. `cat data.txt | grep x` is refused, while `cat data.txt|grep x` passes, because the tokenizer leaves `data.txt|grep` as a single token. The function is therefore a tripwire for obvious mistakes, and it cannot serve as an enforcement boundary. Which commands and operators to permit is the application's decision. Actual control comes from isolation: the entire session runs inside a container or a virtual machine.